**The komoot Connector for Claude**

komoot is a service that helps people discover outdoor routes and points of interest near any location. A connector for it is listed in the Claude marketplace under the tagline "Discover outdoor routes and highlights", and the listing carries an "Add to Claude" button. The two nouns in the tagline, routes and highlights, name the two kinds of content that Claude can find through the connector.

Routes come from komoot's route library, which the marketplace listing describes as community-verified. Four activities are named: hiking, cycling, running and mountain biking. Two of these are done on foot and two on a bicycle, and the listing names mountain biking separately from cycling.

Highlights are individual places. The listing gives five examples: viewpoints, summits, waterfalls, cafés and mountain huts. Because these are introduced with the words "such as", they illustrate the category and are not presented as a complete list. The examples mix features of the landscape, like a summit or a waterfall, with built places, like a café or a hut.

What Claude finds can be shown as a widget, meaning a visual element that displays the results. The listing names two forms, an interactive map and a carousel. The information shown covers route details, photos, distance, elevation, duration and difficulty, together with links to komoot.